**The script can read but not change anything**

A construction software developer has one job that reports which hosts Claude may reach and a second that adds new ones. She plans to run both with a key that was set up only for reporting.

Domain entries, the allow and block rules in a Claude Tag Bundle, are managed through the Claude Tag API, a beta for Claude Enterprise organizations only. On top of the general Claude Tag API prerequisites, she needs three things:

- An Enterprise Admin API key in `ANTHROPIC_API_KEY`. The `read:claude_tag` scope covers the report, and the second job needs `write:claude_tag` to make changes.
- The Bundle's ID, which begins with `capp_`.
- An attachment. The Bundle must be attached to each channel or workspace where its entries should apply, so she checks this for every project channel.